**When sending output to a file broke an approval rule**

Nadia analyzes survey data and had allowed Claude Code to run her Python scripts without asking. She noticed that commands saving their results to a file with `>` were treated differently, and she considered writing a separate rule for each one.

Extra rules became unnecessary with Claude Code 1.0.123 (September 23, 2025). That release made Bash permission rules, the patterns that bash commands are matched against, support output redirections when matching. Her existing rule is:

```
Bash(python:*)
```

From 1.0.123, it matches a command that redirects its output:

```bash
python script.py > output.txt
```

Nadia keeps the single `Bash(python:*)` rule. If a redirected command still fails to match, `claude --version` tells her whether her installation predates the change.